**Q: I'm about to add a small utility function to the Anthropic TypeScript SDK. If I leave it out of the docs, it isn't really public API, right?**

It is public if a user can reach it. The CLAUDE.md contributor file of anthropics/anthropic-sdk-typescript counts anything reachable without going through a private or internal name as public, documented or not. The rule appears under "Rules every client library shares", a set of design rules that don't depend on the language, where a "helper" means hand-written public code built on the generated client. New things start private and are made public on purpose, only when users need them, because every public name has to be supported from then on. A helper, constant or option that only the SDK uses stays private, even if exposing it would be convenient.